A failed `POST /v1/organizations/external_keys/{external_key_id}` request to the Claude API may be one of the general HTTP errors or one of two specific errors, which a client identifies by reading `error.details.error_code` in the response body. With HTTP 400, that field can hold `external_key_in_workspace_policy`. With HTTP 403, it can hold `sandbox_egress_restricted`. Both codes belong to the beta Update External Key endpoint.